**`message.content` with several tool use blocks**

`message.content` on a Claude API response is a list of blocks, and that list can hold more than one tool request. A single response might contain a `TextBlock` followed by two `ToolUseBlock` entries, one for "10 + 10" and another for "30 + 30". A tool use block is Claude's request to run one tool. Your application processes each of these blocks separately and returns a separate tool result block for each one.